`read:compliance_activities` and `read:org_audit` are scopes for a Compliance Access Key in Anthropic's Compliance API. Either one allows the key to read Security posture events, which are the Activity Feed's records of changes to attestations on the Security posture page. The scope is one of three conditions: the Compliance API must also be enabled, and the key must cover the organization whose events are being read.